Mid-conversation system messages preserve a cached prefix only if something was cached in the first place. These are `role: "system"` entries appended to `messages` in the Claude Messages API on supported models such as Claude Opus 5.6. Prompt caching must be requested with a `cache_control` field, in one of two ways: automatic caching through the top-level field, or an explicit breakpoint. When a request includes neither, the API caches nothing, and the entire conversation is charged at the regular input token price on every request.